# What each way of stopping Claude Tag deletes

Claude Tag, which is Claude in Slack, can be stopped in six ways. They appear below from quietest to most complete, with their effect on data. A scope means a channel, a workspace, or the whole organization.

| Level | Action | Data deleted |
| :- | :- | :- |
| 1 | Ask Claude to stay quiet | None |
| 2 | Remove it from the channel | None |
| 3 | Turn off the scope's switch | None |
| 4 | Remove the channel's scope | The channel's sessions, memory, routines, and published artifacts |
| 5 | Delete the bundle | The bundle's credentials, everywhere it applied |
| 6 | Uninstall the app | The workspace's Claude data, as when disconnecting the workspace |

After Claude is removed from a channel, the channel's memory and routines remain, and adding Claude again restores them. If the organization has set a retention period for sessions, sessions inactive for longer than that period can still be deleted after levels 1 to 3.

Level 4 is **Remove this scope** in the **⋯** menu of the channel's page. Claude may go on answering with inherited access when the workspace's setting is on, or when it has none and the **Slack** page's setting is on, so run `/remove @Claude` first.

Level 5, **Delete bundle**, spares memory, routines, and transcripts, though a channel rule that had no other bundle loses its environment. Running sessions may briefly retain a revoked credential.

Level 6 removes Claude from the workspace. On Enterprise Grid, when the Grid is connected to Claude and an org-wide installation includes the workspace too, Claude stays active there and the data might not be deleted.

To bar channels by name ahead of time, add a blocked channel pattern instead.